**How to generate a TRES Finance report through the TRES MCP GraphQL API**

Users who want a report produced programmatically can use the TRES MCP GraphQL API. The tres-report-advisor skill in the TRES Finance plugin for Claude Code lays out three steps.

**Step 1: Confirm the report.** Call `availableReportTypes`. This confirms that the report exists and returns two values for it, `exportType` and `entitiesType`.

**Step 2: Choose the export mutation.** The `entitiesType` value decides which mutation to call:

| `entitiesType` | Export to call |
|---|---|
| `ASSETS`, `BALANCE`, `HISTORICAL_BALANCE` | `organizationBalance` |
| `LEDGER` | `transaction` (supports `timestamp_Gte` / `timestamp_Lte`) |
| `ACCOUNTS`, `GENERAL` | `internalAccount` |

**Step 3: Wait for the result.** Poll the `report` query until `status=DONE`, then use the `link` field.

**Plan for reports that need several exports.** Asset Fiat Values (`DAILY_ASSET_PRICING`), the report of hourly asset pricing for a day, covers a single 24-hour period. A user who needs pricing across several days has to generate multiple exports, so an automation for three days of prices needs three exports of that report.

**Keep the identifier in view.** The skill instructs Claude to always include the `exportType` when it recommends a report. Users can then reference that value in the API or in their automation setup.